Recorded request bodies serve as the test suite for a fitness-coaching app. When its Anthropic SDK is upgraded to the major version for Claude API version `2026-10-21`, the message type looks different, and the developer fears re-recording every snapshot.

The type was split by role. Earlier SDK versions used one `MessageParam` for all roles. It is now a union, meaning a value is one of several types: `UserMessageParam`, `AssistantMessageParam`, or `SystemMessageParam`. The beta counterpart follows the pattern, with `BetaMessageParam` made of `BetaUserMessageParam`, `BetaAssistantMessageParam`, and `BetaSystemMessageParam`.

This split doesn't alter what goes over the wire: the requests that the SDK sends have the same fields and values as before. The edits belong in the code that builds or inspects messages. Other `2026-10-21` changes, such as the removal of `temperature`, `top_p`, and `top_k`, are separate.